The "don't ask again" choice is missing from the publish prompt in four situations: inside a subagent, following a background task result, following another person's message, and following a compaction. Turning Artifacts off in settings also reaches sessions in progress, whose calls are then refused. Both changes concern the Artifact tool and its publish prompt, and both shipped in Claude Code 2.1.327.